**Our app already uses the OpenAI SDK. Can we just point it at Claude and ship that to production?**

You can point it at Claude, but shipping it that way is usually the wrong plan. Anthropic offers an OpenAI SDK compatibility layer, which lets an official OpenAI SDK call the Claude API once you change a few lines of code. Its main job is evaluation: trying Claude models and comparing their capabilities. For most use cases, Anthropic does not regard it as production-ready or as a long-term solution. Use it to find out how Claude handles your workload, and plan on the native Claude API for the version you intend to run over time.